Henrik restores bicycles and has designed a custom cable guide. He wants to print a copy on his own machine tonight, and he also wants to send the design to a friend who edits parts in a separate engineering program. He isn't sure which kind of file each job calls for.

Claude 3D Builds, the beta Claude feature announced on Dec 21, 2026, exports three file formats in its "Build it" step. STL and 3MF files are for 3D printing, so Henrik would export either of those for his printer. A STEP file is for other CAD (computer-aided design) software, which makes it the export to send to his friend. The choice follows the destination: STL or 3MF for printing, and STEP for another CAD program.